# Three Memory Store Limits, Told as Incident Notes

These illustrative notes cover memory stores, the public beta feature of Claude Managed Agents that keeps small text documents (memories) across sessions.

## The second deploy fails with a 409

**Symptom:** A Python deploy script runs this call on every release. It succeeds once, then returns `409`.

```python
client.beta.memory_stores.memories.create(
    store.id,
    path="/glossary.md",
    content="SKU means stock keeping unit.",
)
```

**Cause:** `memories.create` makes a new memory at `path` and does not overwrite. An occupied path produces `memory_path_conflict_error`.

**Fix:** The error carries `conflicting_memory_id`, the ID of the memory already at that path. Pass that ID to `memories.update`, which addresses memories by ID, to change the content.

## A running session cannot pick up a store

**Symptom:** The application creates a session, identifies the customer afterward, and tries to add the customer's store with `sessions.resources.add()`.

**Cause:** That method does not accept the `memory_store` type. Stores attach at session create time only.

**Fix:** Look up the store first, then list it in `resources[]` when creating the session, next to any `file` or `github_repository` entries.

## The plan calls for twelve stores

**Symptom:** A design gives each of twelve topics its own store and attaches them all to one session.

**Cause:** A session can attach at most 8 memory stores.

**Fix:** Split stores by owner or lifecycle instead of by topic. One read-only store of shared reference plus one read-write store per user is a fitting arrangement, and topics can be separate files, each up to 100KB, inside a store.